**Q: What does each category's write-up look like in a product-legal launch review?**

The launch-review skill in Anthropic's claude-for-legal repository gives Claude a five-field template:

```markdown
### [N]. [Category]

**Checked:** [what you looked at]
**Finding:** [Clear | Needs work | Blocker | Skipped]
**Detail:** [what the issue is, if any — specific to the PRD, not generic]
**Calibration:** [per the config CLAUDE.md — this is usually an FYI / usually needs X / usually blocks]
**Action:** [what has to happen, who owns it, by when]
```

The config file is `~/.claude/plugins/config/claude-for-legal/product-legal/CLAUDE.md`, which holds the team's risk calibration. When a category doesn't apply, Claude is told to say so with a one-line reason and not to pad.